An analyst at a consulting firm is preparing a slide on automated hiring and needs hard numbers on volume, cost and quality from a single real deployment. He wants figures he can attribute to a named publisher.

Anthropic's case study on micro1, a recruiting company that runs technical interviews with Claude, supplied three of them. On volume, it reported that micro1 conducted over 3,000 AI interviews per day. On cost, it reported that micro1 reduced recruitment costs by 85% compared to traditional methods. On quality, it reported 5x higher human interview pass rates, meaning the share of candidates who pass when they go on to interview with a person. The analyst labels all three as results reported in Anthropic's micro1 case study, and he keeps the comparison attached to the cost figure: the 85% reduction is measured against traditional recruiting methods.